**Does the 300K output beta work on Opus 5.6?**

*My Go batches run on `claude-opus-5-6`. A teammate says I can add the 300K output beta and it applies to any Claude model. If Opus isn't covered, could I move to Sonnet 5.6?*

Your teammate is mistaken, and the switch wouldn't help. The `output-300k-2026-03-24` beta lifts the `max_tokens` cap for Message Batches to 300,000 only on supported models, and neither Claude Opus 5.6 nor Claude Sonnet 5.6 is among them.

On a model that does support the beta, the Claude Go SDK setup is to send the batch through `client.Beta.Messages.Batches` and set `Betas: []anthropic.AnthropicBeta{"output-300k-2026-03-24"}` on `BetaMessageBatchNewParams`. While your requests target Claude Opus 5.6 or Claude Sonnet 5.6, don't design the job around a 300,000-token cap from this beta.